**Clicked Accept on the admin consent link for the Claude Microsoft 365 app and landed on an error page. Did it fail?**

Possibly not. When you approve the Microsoft 365 connector's apps through admin consent links, judge the result by the address bar, not by the page content. Look at the URL Microsoft redirected you to. If it includes `admin_consent=True` and carries no `error` parameter, the approval went through, even when the page displays an error. Check this for both apps, **M365 MCP Client for Claude** and **M365 MCP Server for Claude**. After both are approved, let your Claude Owner know that people can start connecting their accounts.